During an incident, Jorge has a terminal, AWS credentials in environment variables and a session ID. He wants a quick look at the threads of an agent session on Amazon Bedrock without writing a program or computing a request signature by hand.

One curl command reaches List Session Threads in Claude's beta Managed Agents API on Amazon Bedrock. The request is signed with AWS SigV4 through curl's `--aws-sigv4` option:

```bash
curl https://bedrock.$AWS_REGION.amazonaws.com/anthropic/v1/sessions/$SESSION_ID/threads \
    -H 'anthropic-version: 2026-10-21' \
    -H 'anthropic-beta: managed-agents-2026-04-01' \
    --aws-sigv4 "aws:amz:$AWS_REGION:bedrock" \
    --user "$AWS_ACCESS_KEY_ID:$AWS_SECRET_ACCESS_KEY" \
    -H "x-amz-security-token: $AWS_SESSION_TOKEN"
```

The region appears twice, in the hostname and in the signing string `aws:amz:$AWS_REGION:bedrock`. The access key ID and secret access key go in `--user`, joined by a colon, and the session token travels in the `x-amz-security-token` header. Jorge sets `SESSION_ID`, runs the command and reads the threads from `data`.